**Q: I review a lot of drafts in Claude Docs. What's the fastest keyboard route to leave a comment on a sentence, or to read one that's already there?**

One shortcut does both jobs: Cmd+Option+M on a Mac, or Ctrl+Alt+M on Windows. To leave new feedback, select the sentence and press it, which comments on your selection. To read existing feedback, put the cursor where the comment is and press the same keys, which opens the comment at the cursor. When you're finished with it, Escape closes the comment, and that key is the same on Mac and Windows.